**Writing our on-call runbook. Is it safe for the engineer to adjust Inference hooks settings while waiting for the breaker to heal itself?**

They can, but doing so ends the self-healing. In Inference hooks for Claude Enterprise, a tripped circuit breaker (enforcement stopped after sustained failures of your AI security server) can reset automatically when the server gives a valid verdict to Anthropic's background test requests. That automatic recovery runs only while the settings are unchanged since the trip. Changing any Inference hooks setting afterward stops the recovery checks, and rotating the signing secret counts as a change.

Put this in the runbook: if anyone changed a setting after the trip, turn **Enforce verdicts** back on by hand once the server is fixed.